**Q: Our company has a seat-based Enterprise subscription. After an update in late August 2026, Claude Code seemed to start on a different model. Did the default change?**

It did. Claude Code 2.1.251, released August 28, 2026, changed the default model for seat-based Enterprise subscriptions to Opus 5. That brought those subscriptions in line with the other premium plans. The change concerned the default model for seat-based Enterprise subscriptions specifically. Run `claude --version` to confirm which Claude Code version you have, and open `/model` to see the model picker.